**A domain-based name does not pin the endpoint's domain**

When a Model Context Protocol (MCP) server is listed as `com.example/weather`, its publisher has shown control of `example.com`. The remote URL is a separate matter, since no check confirms that it sits on that domain. Domain proof of this kind comes from DNS authentication or HTTP authentication in the MCP Registry, a service still in preview.